**Migrating notes from an old project say computer use is beta-gated. Is that still true if I'm calling Claude Opus 5.6?**

Not with the toolset. Put one entry in the `tools` array of your Messages API request and send it with no beta header:

```json
"tools": [{ "type": "computer_toolset_20260801" }]
```

That entry gives Claude 17 member tools, which are individual desktop actions such as `screenshot`, `left_click`, `type` and `zoom`. Your application executes them in an environment you control.

Your notes still hold for some models. Claude Opus 4.7, Claude Opus 4.6, Claude Sonnet 4.6 and Claude Opus 4.5 support computer use only through `computer_20251124`, which does require a beta header. Other models, such as Claude Opus 5.5 on the Claude API, accept only the toolset and return a 400 error for earlier versions. The computer use tool isn't currently available in Claude Managed Agents.